Sofia has just deployed the JSON file describing her remote MCP server and wants to confirm it's hosted properly, without adding another entry to her server list. The file is a Server Card, and the MCP Inspector web client (2.21.0 and later) can test it. She opens **Add Servers → Import from Server Card…** and clicks the arrow on the **Fetch** split button, which switches it to **Check**. That action runs the hosting checks on a card URL, a catalog URL or a domain, and it neither imports nor connects.

What she types matters. **Fetch** falls back to `<url>/server-card`, but **Check** tests a URL exactly as given. Sofia therefore enters the card's own URL, the one ending in `/server-card`, and not the MCP server's. The button becomes enabled once the field holds a target that the selected action accepts.